The `web_search` and `web_fetch` configuration in Claude Managed Agents is checked a second time at run time, when a session first initializes the tool. A setting that was accepted earlier may have stopped being valid by then. In that case the session emits a `session.error` event and moves to `idle`. It makes no retry, so the application should watch for that event and correct the setting.